**Knowing when to stop paging through organization members in the Claude API**

A loop that collects every member of an organization needs a signal for whether another request would bring more results. The response offers a true-or-false value for this, and it refers to the direction in which the page was requested. While it is `true`, a forward loop can pass the response's `last_id` as `after_id` and continue; once it is `false`, that direction has nothing further. The field is `has_more`, returned by List Users (`GET /v1/organizations/users`).